While building a quiz game on the Zoom Video SDK for Linux, a hobbyist programmer needs two kinds of message: a question that goes to everyone, and a private note to the one player who answered correctly.

Both go through the command channel, which carries custom data between participants in one session. According to the Zoom plugin's Linux example in Anthropic's knowledge-work-plugins repository, the sender gets the channel with `getCmdChannel()` and calls `sendCommand()`. The first argument chooses the audience: `nullptr` broadcasts to all participants, and a user pointer targets that one user.

```cpp
m_cmdChannel = m_sdk->getCmdChannel();
m_cmdChannel->sendCommand(nullptr, command.c_str()); // broadcast
m_cmdChannel->sendCommand(user, command.c_str());    // targeted
```

On the receiving side, the message arrives through the `onCommandReceived(sender, command)` callback, which also identifies who sent it. These calls must be made from the GLib main thread.